# The smallest frontmatter an Agent Skill can have

When starting a new Agent Skill with no license, environment requirements, custom metadata or pre-approved tools to declare, four lines of header are sufficient. Two of them are `---` delimiters, which enclose the YAML frontmatter. The other two give the skill's name and explain its function and when it applies:

```markdown
---
name: skill-name
description: A description of what this skill does and when to use it.
---
```

This is the minimal form of the `SKILL.md` file, built from only the required fields `name` and `description`.